**Can I save time on the MCP tunnel setup by dropping in our corporate CA's cert and key?**

Don't do that. Under the "Your own CA" option for a Claude Enterprise MCP tunnel, the certificate authority's private key lives in the deployment. On Kubernetes, anyone who can read the namespace's Secrets can read it. On Docker Compose, anyone who can read the `data/` directory can. Loading your company CA would expose its key to all of those people, so keep it out. Instead, make a new, empty directory and create a CA there that serves this one tunnel only. If no CA key may be in the deployment at all, pick "Your own server certificate", where you issue and renew the proxy's certificate yourself from a dedicated CA.